**Q: The Glean plugin for Claude has two agents with "analyzer" in the name. How do they differ?**

They differ in what they read and what they extract. The `activity-analyzer` agent works on user activity data, which it analyzes to categorize by priority, identify patterns and extract accomplishments. The `meeting-analyzer` agent works on meeting transcripts, searching and analyzing them to extract decisions, action items and key discussion points. A question about what was decided in a meeting fits `meeting-analyzer`, while a question about what someone accomplished, judged from their activity, fits `activity-analyzer`.